**`/meetings/{meetingId}/transcript`**

`/meetings/{meetingId}/transcript` is the transcript path of the Zoom Meetings API, and the Meetings reference in the partner-built Zoom plugin (anthropics/knowledge-work-plugins) lists two operations on it. GET gets a meeting transcript, and DELETE deletes a meeting or webinar transcript. Both are grouped under the Cloud Recording tag, and their operation IDs begin with a capital letter.

```
GET     /meetings/{meetingId}/transcript   GetMeetingTranscript
DELETE  /meetings/{meetingId}/transcript   DeleteMeetingTranscript
```